**Q: Say my database bill jumps one day. What happens if I ask Pelanor why?**

Anthropic's case study on Pelanor, a Claude-powered cloud cost platform, uses almost that example: "why did our database costs spike 40% last Tuesday?" It says Claude answers by tracing the increase through specific microservices, identifying the code changes that triggered it and even finding the engineer responsible. You can then ask follow-up questions, which the case study describes as turning weeks of manual investigation into an immediate natural conversation. The case study does not say which Claude version handles these questions. It names Claude 3 Opus as the model that won Pelanor's evaluation and Claude 4 Opus as a later adoption.